`/ip-legal:matter-workspace new <slug>` is the command that the `/ip-legal:cease-desist` skill tells Claude to offer, pre-populated, after triaging an incoming cease-and-desist letter. Two conditions apply: no matter exists yet for the letter, and the matter is material.

```
/ip-legal:matter-workspace new <slug>
```

The skill, part of the ip-legal plugin in Anthropic's claude-for-legal repository, does not make the matter-creation call itself. It surfaces the recommendation, and the user decides.